**`action` changes need three companion fields in the Claude Tag API**

`action` on a Claude Tag domain entry is either `{"type": "allow"}` or `{"type": "block"}`. An update that moves it from one value to the other, in either direction, must carry three more fields in `match`: `ports`, `methods`, and `path_patterns`. They have to travel in the same request as the new `action`. Without them, the update returns `400` and no error code. These rules are part of the beta Claude Tag API for Claude Enterprise organizations only.